An amateur orchestra's secretary asks a friend to let Claude answer "what's on that day?" from the group's calendar. The friend knows Python and wants the smallest read-only lookup that would work.

One typed argument, a docstring and a string result are enough. The `@beta_tool` decorator from the Claude Python SDK makes the function usable by the beta tool runner and derives its input schema from the signature:

```python
import json
from anthropic import beta_tool

@beta_tool
def list_calendar_events(date: str) -> str:
    """List all calendar events on a given date.

    Args:
        date: Date in YYYY-MM-DD format.
    """
    return json.dumps(
        {"events": [{"title": "Existing meeting", "start": "14:00", "end": "15:00"}]}
    )
```

The docstring's opening line says what the tool does, and its `Args:` entry spells out the date format. `json.dumps(...)` converts the result to the string that the function returns. The function goes into the `tools` list of `client.beta.messages.tool_runner()`.